# How to Prepare a Company Submission to the Official MCP Registry

This checklist is for an employee who is about to submit a company's Model Context Protocol (MCP) server to the official MCP Registry, the repository of community-built servers that is currently in preview. Each step follows the Registry's Terms of Service, effective 2025-09-02.

1. **Confirm eligibility.** You must be 18 or older, and applicable law must not bar you from accessing or using the Registry.
2. **Confirm your authority.** Using the Registry on behalf of an entity means that you represent and warrant that you can bind that entity to the Terms. From then on, "you" in the Terms means the company.
3. **Log in by an approved method.** The Registry maintainers decide which login methods are accepted, and these may involve applications or other software owned by third parties.
4. **Give accurate details.** You may be asked for information such as identification or contact details. It has to be accurate and current, and you agree to report updates promptly. Your use may be monitored to ensure quality and to verify compliance with the Terms.
5. **Check who owns the metadata.** Submitted server metadata is dedicated to the public domain under CC0 1.0 Universal, so you must hold the copyright or have the copyright owners' permission to make that dedication. It is perpetual, irrevocable and worldwide, and it includes a waiver of moral rights to the fullest extent that the law permits.
6. **Keep the use lawful.** Comply with applicable law, regulation and third-party rights, including rules on import or export of data or software, privacy and intellectual property. Do not use the Registry to encourage or promote illegal activity, or the violation of third-party rights or terms of service.